**I was going to have my listener notify on every match and archive aggressively, figuring those actions are harmless. Bad idea?**

Both parts go against the advice for listeners in the Claude Agent SDK email-agent demo. A listener, the TypeScript script that reacts to email events, should notify only when something is truly important. When it does, set an appropriate priority in the notify options, choosing among `"low"`, `"normal"` and `"high"`, and provide relevant quick actions with the notification.

```typescript
await context.notify(`Urgent from boss: ${email.subject}`, {
  priority: "high"
});
```

As for archiving, the demo warns that side effects such as archiving and starring are permanent, so be mindful about which emails your handler acts on.